Native Zoom SDKs are upgraded in four steps, according to the SDK Upgrade Guide in the partner-built Zoom plugin (Anthropic's knowledge-work-plugins repository). First, download the new SDK from the Zoom Marketplace at https://marketplace.zoom.us/, which requires signing in. Second, replace the SDK files in the project. Third, update linker or framework settings if they need it. Fourth, rebuild the project. The guide lists this procedure separately from the npm commands it gives for the Web SDK.